**A maps tool called `navigate` next to Claude's browser**

A delivery app could define a custom tool named `navigate` for driving directions and also add `browser_toolset_20260801`, the browser use tool, to the same Claude Messages API request. The browser toolset has its own `navigate` member, which opens a URL. A lookup table keyed on the tool name can't separate the two and may hand a call to the wrong code. Browser calls carry `"toolset_name": "browser"`, so the safe key for choosing a handler is the pair of `toolset_name` and `name`.